**`SendMessage` and the Agent tool in Claude Code 2.1.77**

`SendMessage` became the way to continue a previously spawned agent in Claude Code 2.1.77 (March 17, 2026), because the Agent tool stopped accepting its `resume` parameter in that version. The call addresses the agent by its ID:

```
SendMessage({to: agentId})
```

The release also changed how `SendMessage` handled stopped agents: it auto-resumed them in the background instead of returning an error.